**Q: If my request involves several files, do I have to prompt Claude one step at a time?**

No. With the Text Editor Tool, Claude can work through a multi-step coding request from a single prompt. Suppose you give a Claude 4 or later model, using tool version `text_editor_20250728`, this request: "write a function to calculate pi to the 5th digit in main.py, then create a test.py file to test it."

Claude reads the existing file, adds the new function, creates the test file and writes the tests, all automatically through text editor commands. Your application still does the hands-on part: each command arrives as a tool use request, and the functions you wrote carry it out on the file system.